With `javascript_exec`, Claude runs script in a webpage through the browser toolset, which is in beta in Anthropic's Python and TypeScript SDKs. The member is off by default. Its danger is data leaving the page: a script is able to send the page's content to any address within the browser's reach. For that reason, leave it disabled until egress rules (network limits on outbound connections) allow the browser to contact only the hosts that the task needs.